**Office file Skills: `pptx`, `docx`, `xlsx`**

`pptx`, `docx` and `xlsx` are the pre-built Agent Skills that Anthropic supplies in the Claude API for Office files. An Agent Skill adds specialized expertise to Claude, and each of these three covers one format:

- `pptx` is the PowerPoint Skill, which creates and edits presentations.
- `docx` is the Word Skill, which creates and edits documents.
- `xlsx` is the Excel Skill, which creates and analyzes spreadsheets.